Confidence below 10% earns an assumption a 5, meaning very unlikely; 10-40% is a 4 (unlikely), 40-70% a 3 (uncertain), 70-90% a 2 (likely), and above 90% a 1 (very likely to be true or work). Beside this Risk Level goes a second figure, Time to Test, counted in months until the assumption's validity is known. The two scores fill the Assumption Analysis Table in Phase 3 of the Risk Assessment and Assumption Analysis skill from Anthropic's Bio-Research plugin.